A librarian in a small town keeps getting the same request at the front desk: older patrons want someone to sit down and show them how their phones work. She would like to turn those one-off conversations into a proper class, but she has never organised one and has no budget line for it. The Claude marketplace lists a plugin aimed at this job, called Senior Digital Skills Class, made by Lex from SigmaStudioz. Its listing describes it as a way to plan, fund, run and measure a hands-on digital-skills class for older adults. Those four verbs match her open questions: what to teach, how to pay for it, how to hold the sessions, and how to tell whether they worked. To get it, she opens the plugin's marketplace page and selects "Add to Claude".